**Linux user, Claude Code in fullscreen mode. Does copying work with middle-click paste?**

It does from Claude Code 2.1.161, released June 2, 2026. That version changed the fullscreen mode clipboard on Linux to use `wl-copy`, `xclip` or `xsel` when they are available. It also made a copy go to two destinations, the regular clipboard and the PRIMARY selection, and the PRIMARY selection is what serves middle-click paste. Claude Code uses those utilities only when available, so check that one is present on your system. The same release corrected the "hold `{key}` for native selection" hint so that it shows the right key for each terminal.